Measured on agentic search benchmarks, programmatic tool calling (Claude calling tools from code in a code execution container) produced gains in both quality and cost. Added on top of basic search tools, this Claude API feature raised performance by an average of 11 percent while using 24 percent fewer input tokens. The benchmarks included BrowseComp and DeepSearchQA, which test multistep web research and complex information retrieval.